An exploit scenario in a security report can read as if someone carried out the attack, but in CLAUDE-SECURITY-RESULTS.md nobody has. Findings rest entirely on reading the code: the scan runs none of it, which means no test run, no fired exploit and no validated proof-of-concept. The report has to state that plainly and avoid suggesting a demonstration took place. The rule, "Never claim something ran that did not," is part of the Claude Security plugin's report spec for Claude Code.